An indie developer making a writing app has an idea for avoiding model costs: add a "log in with your Claude account" box, save each user's session token, and send requests on their subscriptions.

Anthropic does not permit any part of that design. Third-party developers may not offer Claude.ai login in their own applications, and they may not route requests through Free, Pro, Max, or Ultra plan credentials on behalf of their users. Collecting, storing, or intermediating Claude.ai credentials or session tokens is also prohibited. Signing in to a Claude account has to complete through Anthropic's own flow. Anthropic reserves the right to enforce these restrictions and may act without prior notice.

The route meant for his app is API key authentication through Claude Console or a supported cloud provider, which applies to developers building products on Claude's capabilities, including with the Agent SDK.